**Q:** Which agents ship in pr-review-toolkit?

**A:** The PR Review Toolkit plugin, found in Anthropic's `claude-plugins-official` repository, contains six agents, each with its own focus:

- `comment-analyzer` covers code comment accuracy and maintainability.
- `pr-test-analyzer` covers test coverage quality and completeness.
- `silent-failure-hunter` covers error handling and silent failures.
- `type-design-analyzer` covers type design quality and invariants.
- `code-reviewer` does general code review for project guidelines.
- `code-simplifier` covers code simplification and refactoring.

They can be run one at a time for a targeted review, or together when you want the whole pull request analyzed.